`served configuration changed again before it was confirmed` is a line that Claude Desktop writes to its log, `main.log`. It appears when the organization's bootstrap server (the HTTPS endpoint returning each user's configuration) gives a different response to every request, for example a new credential each time. A running app needs two background re-checks in a row with the same values before it acts on a change. In this situation it applies none of the changes until it relaunches, and it shows no restart prompt.